**How to retrieve Cowork and Claude Code transcripts with the Compliance API**

The Compliance API exposes session transcripts through two sets of endpoints, split by where a session runs. Both launched in beta for Claude Enterprise organizations, and both left beta for Cowork and Claude Code sessions on August 26, 2026.

1. Use your existing Compliance Access Key. It needs the `read:compliance_user_data` scope, which serves both sets of endpoints.

2. For Cowork and Claude Code sessions that run on your users' machines, call the local endpoints, introduced on August 11, 2026. The first lists sessions across the organization, the second returns the metadata of one session, and the third returns its transcript.

```
GET /v1/compliance/apps/sessions/local
GET /v1/compliance/apps/sessions/local/{session_id}
GET /v1/compliance/apps/sessions/local/{session_id}/messages
```

3. For Cowork sessions started on claude.ai web or mobile, call the remote endpoints, introduced on August 3, 2026. List the sessions with the first, then fetch a transcript with the second.

```
GET /v1/compliance/apps/sessions/remote
GET /v1/compliance/apps/sessions/remote/{session_id}/messages
```

These endpoints read sessions. To decide whether a prompt runs at all, use inference hooks, in beta for Claude Enterprise organizations since August 5, 2026. You point Claude at your organization's AI security server, and every governed prompt in claude.ai, Cowork and Claude Code is held until that server answers with an allow or deny verdict. Inference proceeds only after the hold. The requests are signed, you can configure how failures are handled, and each denial is recorded in the compliance Activity Feed.